**Q: Am I right that Cox Communications' sales agent does more than draft emails, and can actually point sellers toward good deals?**

Correct. SAMI, the sales side of Cox's "ami" suite of marketing and sales agents, can help proactively identify high-priority opportunities for a seller and then help pursue them. The June 29, 2026 Claude case study says it runs on Claude through Amazon Bedrock, as the other "ami" agents do. Prep documents, call scripts and customer emails that sellers once built by hand are now assembled automatically. SAMI draws together account history, product usage, prior call-center sentiment, propensity to buy and a recommended script specific to the micro-industry, alongside competitive intelligence pulled from public signals.